Some tasks are better delegated than worked through in a live conversation. A person with such a task can give Claude a brief, leave to do something else, and return to find the results, while keeping the ability to steer the work from anywhere. Anthropic's product built for this kind of handoff is called Claude Cowork.